**Before and after: revising a scheduled run's first message**

A developer is building a scheduled deployment, an agent that starts a new session at set times, on a self-hosted Claude Managed Agents server (access by request through the Anthropic account team). The first draft of the opening message reads:

```
Read the attached file and the repository, then write the weekly summary.
Ask me if anything is unclear.
```

The draft has two faults. Creation works as on the hosted service once the client points at your server, but the server takes only user messages as initial events and only memory stores as resources. No uploaded file or repository can be used. The invitation to ask is also harmful, because a run can stop to wait for a person, and a wait for approval can hold a worker for an hour.

The revision:

```
Write the weekly summary from the notes in your memory store.
Nobody is available to answer questions during this run.
```

The developer also gives the agent tools that need no approval.

Ownership of the memory store comes next. The deployment is created with the developer's own sign-in, so if the runs need a colleague's memory store, skill, or subagent, the server saves the deployment and refuses every run. A clean save proves nothing here. Later, if something the schedule uses, such as a vault, is archived or missing, the run is refused and the schedule is paused.

After the first run, the developer reads the session history. A run is marked a success once its session starts, even if a model call then fails. Should sessions stop starting, listing the runs that have errors with the server API key shows why.